# Advice column: a private wiki and an agent that remembers

**The letter.** "My team uses Claude Managed Agents (beta) through Claude Models on Google Cloud (Anthropic managed). Our agent relies on a memory store, and we want it to read our company wiki through a private MCP server. Should we move to a self-hosted sandbox to get both?"

**The reply.** On your platform, that move would cost you the memory store and would not give you a tunnel to the MCP server.

Start with memory. Ordinarily, memory stores follow you from a cloud environment, where Anthropic runs the sandbox, into a self-hosted sandbox on your own infrastructure. Your platform is one of two exceptions, and Claude Platform on AWS is the other. On both, memory stores are usable only from cloud environment sessions, so they would not carry over.

Now the wiki. Anthropic connects to an agent's MCP servers; your worker, the program that runs tool calls in a self-hosted sandbox, does not. An MCP tunnel is how a private server can be reached, but tunnels are offered only on the Claude API, where they are in research preview and need an access request. Neither environment type has them on Google Cloud or on Claude Platform on AWS.

There is a third difference to know about before you self-host on either platform: the worker uses the platform's credentials in place of an environment key. Credentials, memory and tunnels make up the set of three that both platforms share.

These limits apply even though Anthropic operates the service on both platforms. Amazon Bedrock is the case where the operator differs, since AWS runs the service there.

As long as the agent needs its memory store on Google Cloud, keep its sessions in a cloud environment.